**I assumed paths in Claude Code's additionalDirectories are relative to the repo root, so I was going to write "packages/shared". Is that right?**

No. In Claude Code's `permissions.additionalDirectories` setting, which grants access to folders outside the working directory, relative paths resolve against the directory you start Claude from. If you launch in `packages/api/`, the sibling package `packages/shared/` is written as `../shared`:

```json
{
  "permissions": {
    "additionalDirectories": [
      "../shared"
    ]
  }
}
```

The repository-root rule you have in mind does exist for a different setting. Paths in `worktree.sparsePaths`, which lists the directories to check out when Claude creates a git worktree, are relative to the repository root. For `additionalDirectories`, count from your launch directory.